**Can a control's verdict change between two Compliance API Security posture runs when the response is identical? That feels like a bug.**

It can, because what you compare against has changed. Suppose `oauth_conditional_access` has no stored Activity Feed activity, and the endpoint shows an `attestation` with `state` `review_due`. On your first run for the organization, that fits decision-table row 10, Look into, and you store a placeholder (a stand-in for the missing activity) at once, with no review. On run 2 the response is the same, but the placeholder is read as an `attested` activity at that `attested_at`. The control now fits row 5, Expected: the attestation is not in effect, so act once on `review_due`.